A performance consultant wants her report on a client's MCP server to include the time a request spends waiting in line behind slow calls, because real callers feel that delay too.

With the MCP Inspector's `--load-open-loop`, a slot (a scheduled call start) that comes due while every worker is busy waits, then starts as soon as one frees. Each call is timed from its scheduled start, so the wait for a worker counts and queueing shows in `latencyMs`.

```bash
mcp-inspector --cli <server> --method tools/call --tool-name search \
  --tool-arg query=mcp --load --load-rate 100 --load-concurrency 20 \
  --load-duration 30 --load-open-loop
```

`--load-concurrency` still caps the calls in flight, here at 20. No slot is dropped while the run lasts, but those still waiting when the window closes are reported in `droppedSlots`. The summary carries `"openLoop": true`. The flag needs `--load-rate` or `--load-step-by rate`.